**Q: I'm new to quality work and keep seeing "NCR" in the claude-for-manufacturing plugin. What is it, and what does one have to say?**

An NCR is a nonconformance report. The plugin's NCR contract, in Anthropic's claude-plugins-official repository, defines it as the formal record that something did not meet its requirement. The contract says the report exists to answer four questions. The first is what was found, meaning the observed condition. The second is which requirement it was measured against. The third is how many parts are affected. The fourth is where those parts physically are, which the contract calls containment and describes as "Five different places, five different actions, five different urgencies."